Create Action URL is an endpoint of the Claude API's beta User Profiles API, through which platforms register the end customers they serve. It creates a link that sends a profile's end customer to the Verification Portal. The call is a POST, and the ID of the user profile goes in the path:

```
POST /v1/user_profiles/{user_profile_id}/action_urls
```